**Pinpointing an exact failure with an error code in Rust**

A Rust tool that should show its own notice when spending has hit an enforced limit needs to identify that single Claude API failure and no other. The Claude API Rust SDK exposes a code on API errors for this purpose. Given `error`, the value inside `CallError::Api`, the check reads:

```rust
if error.error_code() == Some(&anthropic::error::ErrorCode::EnforcedSpendLimitReached) {
    eprintln!("Stopping: enforced spend limit reached");
}
```

The method is `error_code()`, and the values to compare it with come from `anthropic::error::ErrorCode`.